**Q: Enterprise Primary Owner here. I turned on Claude Data under Templates and figured that covered certified queries and live sharing too. Does it?**

It doesn't. Certified queries and live sharing are beta features with their own settings, separate from the Claude Data setting under **Templates**. Owners and Primary Owners on Team and Enterprise plans find them in Organization settings > Artifacts, under **Data**. On Enterprise plans both are off by default, while on Team plans both are on by default.

Certified queries are the official queries your data team has approved, which Claude can reuse in new dashboards. Live sharing lets people in your organization see a dashboard's results from someone else's connections. It runs on the sharer's access, so viewers see results even without access to the data source, and the sharer should check the dashboard first.